Faster initialization of a full-page Zoom meeting in the browser comes from preloading WebAssembly, which the Zoom Meeting SDK for Web does with `ZoomMtg.preLoadWasm()`. That call sits in a sequence: a check with `ZoomMtg.checkSystemRequirements()` precedes it, `ZoomMtg.prepareWebSDK()` follows it, and `ZoomMtg.init()` comes after both, with `ZoomMtg.join()` placed in init's `success` callback. `ZoomMtg` is imported from `@zoom/meetingsdk`. This ordering is the Client View full example of the Zoom plugin in Anthropic's knowledge-work-plugins repository.

```javascript
import { ZoomMtg } from '@zoom/meetingsdk';

// Check system requirements
console.log(ZoomMtg.checkSystemRequirements());

// Preload WebAssembly for faster init
ZoomMtg.preLoadWasm();
ZoomMtg.prepareWebSDK();
```